A trip-planning agent built on Claude Haiku 5.5 sometimes disregards what travelers type while it is searching for flights. The app forwards everything that arrives mid-task, both traveler messages and its own updated fare limit, as a `role: "system"` message placed after the tool results.

The Claude API handles these two kinds of text best in different places. An updated value that comes from the developer, called the operator, can go in a system message instead of the user message, so the fare limit is fine there.

The traveler's words are the problem. After tool results, Claude Sonnet 5.5 and Claude Haiku 5.5 can ignore a user's words inside a system message, treating them as a prompt injection. Put those words in the user message, as a text block following the last `tool_result` block, before that message is first sent.